Enterprise Frontier Safeguards (EFS) has a hard prerequisite: a storage bucket that the customer owns. The beta provides Zero Data Retention to eligible organizations using Claude's most capable models, and it can't be used without that bucket. A workspace left on Anthropic-managed storage does not count as being on EFS. The reason is that Anthropic stores encrypted copies of the prompts and responses from such a workspace.